**Covering a whole GitHub organization with Code Review**

Picking repositories individually is unnecessary when an admin wants reviews across an entire GitHub organization. One option covers all of the organization's repositories, and those added afterwards fall under it too. According to the changelog entry for Claude Code 2.1.304, which added it, the option is found in the Code Review admin settings.